Temper, Datadog's specification-driven kernel, will load a spec only after it passes four independent verification layers. Symbolic reasoning proves that each guard is satisfiable and each invariant is inductive. Exhaustive state exploration visits every reachable state. Deterministic simulation and randomized property testing make up the other two layers. For a small spec, the whole cascade finishes in well under a second.